List Slack Channels, the beta Claude Tag endpoint `GET /v1/organizations/claude_tag/slack_channels` in the Claude API, documents four specific error codes, and all of them use HTTP status 403. They are `api_key_scope_missing`, `claude_tag_writes_not_enabled`, `compliance_configuration_restricted` and `organization_level_scoped_api_key_required`. The code is found at `error.details.error_code` in the response body. Like any method, this endpoint can also return the general HTTP errors.